**My client needs to read dozens of MCP resources, and sometimes I'd like to `seek` within one the way I would in a local file. Is anyone working on batch reads or seeking?**

Yes, both are on the agenda of the MCP Filesystems Working Group. Its charter plans to investigate which filesystem read semantics fit the Model Context Protocol. Two specific items are named: bulk reads that cover several URIs in one request, and whether the protocol can support a `seek` operation. The `seek` item is framed as an open question about feasibility, so the group may or may not adopt it. Whatever read semantics it settles on would be defined for Resources in an Extensions Track SEP.